Anthropic's `k12-lesson-plan-creation` skill, which builds classroom-ready, standards-aligned lesson plans, uses one five-part structure for English language arts plans in all grade bands. The parts appear in this order: (1) At a glance, (2) Learning goal, (3) Vocabulary & anticipated challenges, (4) Lesson sequence, and (5) If you adapt this lesson. The lesson phases inside the plan change by grade band, while these five headings stay the same.